**Knowing the request landed**

Oluwaseun, an office manager, tags Claude in a busy Slack channel to ask about a vendor list. Messages scroll past quickly, and he has taken to posting the same request twice in case the first one was lost.

Claude Tag gives him a signal that makes the repeat unnecessary. When a user @-mentions Claude in a channel, Claude reacts to that message with an emoji within a few seconds to show that it picked the message up. Oluwaseun can post once and watch for the reaction on his own message.

The message goes to the channel's own session, which is the session Claude works from at the channel's top level. From there, Claude answers in a thread under his message or starts a working session in that thread if the request needs more work.